Resent history is the reason a developer's token tally can drift from the figure the model is working against. A client that includes the whole conversation in every follow-up request, and sums usage over those requests to follow its spend, might arrive at a different number than Claude does. Summing usage across the loop remains the way to track spend on the client side. The server-side figure, the countdown of the Claude API's beta task budgets feature, covers tokens processed in the current agentic loop rather than tokens sent again.